A user whose prompt or file is blocked often needs to know who to contact or where to request an exception. With Inference hooks in Claude Enterprise, the error shown after your AI security server returns a deny is built in a fixed order: the `deny_reason` that the server gave for that request (if present), a blank line, and then text that you wrote. That closing text is limited to 500 characters, and you set it under **Custom blocked prompt message**.